**If I collect every `artifacts` entry, do I have all of Claude's output?**

*Terse version: Compliance API, Get chat messages, union of all `artifacts` arrays. Complete or not?*

Not complete. The `artifacts` array lists versioned documents that the assistant generated or updated, and two kinds of output fall outside it. Code artifacts, whose IDs begin with `cart_`, are never listed there; the List code artifacts endpoint returns them, without identifying the chat each one came from. A report from Claude's Research feature may or may not be listed, and when it is absent its text is in the message's `content`. Files that the assistant created through tool use are kept in a separate array too, `generated_files`. All of this applies to Claude Enterprise organizations.